**Trained resistance plus automatic scanning still leaves work for you**

A developer who sandboxes the browser, limits reachable domains, rejects unsafe URL schemes, and asks a person to approve consequential actions is not duplicating Anthropic's effort. Those precautions matter because Claude, including supported models like `claude-fable-5-2` and `claude-haiku-5-5`, can still obey instructions planted in a webpage over the developer's own. Anthropic lowers that risk with training that teaches the model to resist prompt injection and with classifiers that check returned screenshots and page text. Both apply to the browser use tool, declared in the Claude API as `browser_toolset_20260801`.